`Model` and `MaxTokens` behave differently when forgotten in an `anthropic.MessageNewParams` literal. The Anthropic Go SDK does not verify that required body or query fields are set, so the request below still goes out. `Model` is a string enum tagged `omitzero`, and it is absent from the request. `MaxTokens` is sent as `0`, which the Claude API can accept and answer with no output.

```go
params := anthropic.MessageNewParams{
	Messages: []anthropic.MessageParam{
		anthropic.NewUserMessage(anthropic.NewTextBlock("hello")),
	},
}
```